A research institute publishes open data across many subdomains, and an admin wants Claude to reach all of them from Slack with one setting. He enters `*.example.com`. Calls to `api.eu.example.com` work, but `example.com` is still blocked.

That is how wildcards behave in Claude Tag's **Add a domain** dialog, which creates a domain entry allowing a hostname with no credential. The **Domain** field accepts a wildcard only as the leftmost label. `*.example.com` covers subdomains at any depth but not `example.com` itself, so the bare hostname needs an entry of its own. Likewise, `www.example.com` and `example.com` count as different hosts.

The **Ports** field is `443` unless the service listens on another port, in which case that port has to be listed. Agent Proxy picks up a new entry within about a minute, in existing threads as well as new ones.